**Which real companies show up in Anthropic's founder's playbook?**

Anthropic names five companies whose founder stories appear in "The founder's playbook: Building an AI-native startup": Ambral, Anything, Carta Healthcare, HumanLayer, and Vulcan Technologies. That list is not complete, since the May 14, 2026 article introducing the playbook ends it with "and more." "Anything" is the name of one of the companies. The founder stories sit alongside the playbook's other material on building a startup around AI, such as its exercises, frameworks, and prompts for using Claude.